# User Profiles in the Claude API: What They Represent and How to Look One Up

A platform that builds on the Claude API often serves other parties. Some platforms offer a product to end-users. Others resell Claude access to companies. The Claude API models each served party as a user profile, represented by a `UserProfile` object, which is a record of an entity that the platform serves through the API. An end-user of the platform's product fits that definition, and so does a company that buys Claude access from a reseller.

A profile's `id` links API traffic to the entity behind it. When a platform sends a Messages request, a Message Batches request or a token counting request, it can place the profile's `id` in the `anthropic-user-profile-id` header. The request is then attributed to the entity that the profile describes.

Profile IDs begin with the prefix `uprof_`, as in `uprof_011CZkZCu8hGbp5mYRQgUmz9`. The same ID is the key for reading a profile back. The Get User Profile endpoint is:

```
GET /v1/user_profiles/{user_profile_id}
```

Its only path parameter is `user_profile_id`, a string holding the ID of the profile to get. The endpoint returns that one profile so that a developer can check the details stored for it.

The ID therefore appears in two positions. In a Messages, Message Batches or token counting request it travels in the `anthropic-user-profile-id` header and says whom the request is for. In a Get User Profile request it sits in the URL path and says which record to read. A reseller that attributes a batch to one of its customer companies uses the header, and the same reseller uses the `GET` endpoint when it wants to see what is stored for that company.